**Two independent continuations of one conversation**

A coding agent may need a second line of work that shares all history so far and then evolves separately. With Claude API message threads (beta), which keep a conversation on the server between turns, the SDK helper can duplicate itself for this. Duplication costs no request and includes fields and request options. A server-side thread for the duplicate appears at its first turn, through a create request holding the complete conversation. Partial history is not an option, since the duplicate begins from everything. The call is `thread.fork()`, written `thread.Fork()` in C# and Go, `$thread->fork()` in PHP and `thread.fork` in Ruby.

```python
alternate = thread.fork()
```